**Q: My SSE connection to a Claude Managed Agents session timed out. If I reconnect, the stream catches me up on what I missed, right?**

No. The Managed Agents session event stream (`GET /v1/sessions/{id}/events/stream`, delivered as Server-Sent Events) has no replay. When your connection drops, whether from an httpx read timeout or a network blip, the new connection carries only events emitted after you reconnect. Whatever the session emitted during the gap never shows up on that stream.

To read the missed events, fetch the session's history from the paginated list endpoint, `GET /v1/sessions/{id}/events`, and merge it with the live stream, using event IDs to drop duplicates.